The memory tool in the Claude API can bring back only the details that were saved in it. Compaction replaces an agent's older messages with a summary from Claude, and if that summary leaves out a detail that never went into memory, the detail is lost. Tell Claude which details to save, for example with this line in your system prompt:

```text
Save each rule and decision for this task in memory.
```